Freelance developer Hana often loses the first afternoon of a new client job to setup chores: finding the current version of a library, preparing configuration, and writing a first piece of code that runs. Her next job is an application on the Claude Agent SDK, and she would like those chores handled for her.

The interactive project creation command in the Agent SDK Dev plugin, `/new-sdk-app`, does that work. It guides the user through setup, automatically installs the latest SDK version, configures environment files, and creates working examples tailored to the user's use case. For Hana, this means she does not have to look up which SDK version is newest, and she begins from examples suited to what her client asked for. The plugin supports projects in both TypeScript and Python.